**Where Respiro's creator shared his Claude workflows**

Helping other people set up their own systems, and posting Claude workflows, experiments and work in progress, were the uses that the creator of the stress management app Respiro listed for a social account of his. He brought it up while answering a question about open browser tabs in Anthropic's Claude Code Day Zero Questionnaire, published May 1, 2026. The founder was Kostiantyn Vlasenko, and the account, which he said he ran actively, was on Threads.